Seventeen of 20 runs obeyed the plan-file instruction in one Claude agent's dated prompt, while the forced-reasoning ritual beside it was ignored completely. Both were deleted in a cost-cutting experiment, and cost did not fall. The explanation goes beyond the model skipping dead text, since followed scaffolding was removed too. Opener text was not what set the price of a run. The agent's per-run cost was bound by turn count and context growth.